A language school's PHP enrolment assistant echoes `$block->text` for everything Claude sends, which assumes that every piece of a message is prose. The staff also want a log line whenever Claude uses the course lookup.

Messages yielded by the PHP SDK's tool runner (beta), the helper that runs tools and loops automatically, can carry both text and tool calls in `$message->content`. Checking each block's class separates them. A `BetaTextBlock` has its words in `text`, and a `BetaToolUseBlock` identifies the called tool in `name`. Both classes belong to `Anthropic\Beta\Messages`.

```php
use Anthropic\Beta\Messages\BetaTextBlock;
use Anthropic\Beta\Messages\BetaToolUseBlock;

foreach ($runner as $message) {
    foreach ($message->content as $block) {
        if ($block instanceof BetaTextBlock) {
            echo $block->text, "\n";
        } elseif ($block instanceof BetaToolUseBlock) {
            echo "[Tool call: {$block->name}]\n";
        }
    }
}
```

Here `$runner` is the value returned by `$client->beta->messages->toolRunner(...)`.